To confirm that a Model Context Protocol (MCP) server is properly connected in Claude Desktop, a user has two options. Connection status and server logs are in Developer settings, under Desktop app. A list of connected servers along with their tools is available from the chat itself: clicking the "+" button at the bottom of the chat box opens a menu, and the entry to select is "Connectors".